**Where `commerce_common` treats earlier models differently**

The `commerce_common` package is the code shared by the shopping agent and the merchant agent in Anthropic's anthropics/commerce-agents repository. Several of its mechanisms are marked in the package README as applying to "earlier models". The table compares those parts with the parts that carry no such label.

| Module | Not marked by model | Marked for earlier models |
|---|---|---|
| `prompt_assembly.py` | Cache breakpoints on the static system block, the tool array and the newest persisted message; per-request context in a system message after the user's message each turn | Per-request context in a second system block |
| `grounding.py` | Nothing | The whole module: `GroundingRule`, the matchers and `first_forced_tool` |
| `turn.py` | User text, eager tool dispatch, `StreamedRound`, tool-result blocks, usage, the model-call log record, the stop reasons that end a turn and their notice, transcript slice | History compaction; `round_closes_turn` |

In `turn.py`, the Messages API helper module, `round_closes_turn` expresses one rule for earlier models: a round made of rendered components and the chips ends the turn. `StreamedRound` in the same file produces a round's `ui_partial` frames while the round streams, and it gives an error result when input could not be parsed.

The turn loop itself depends on the model too. `append_only_history` in `config.py` picks the loop from the model. It sits beside `BaseAgentConfig`, the configuration class whose scope takes in models along with identity, budgets, capabilities, memory, caps and long sessions.